A developer's job that compares supplier quotes for a restaurant group ended with `program_error` and no explanation, on a busy afternoon with heavy API traffic. The job was a workflow run in Claude Managed Agents (beta), where a program written by the agent runs other agents in session threads.

One possible cause lies in the threads. When a thread's model request is rate limited or the model is overloaded and retries run out, the thread fails. If the workflow lets that failure end the run, the run ends with `program_error`, which doesn't name the cause. To find it, the developer reads the failed threads' events and looks for a `session.error` of type `model_rate_limited_error` or `model_overloaded_error` whose `retry_status.type` is `exhausted`.